**Analyzing an organism with no auto-suggested genome**

The nextflow-development skill (bio-research plugin, anthropics/knowledge-work-plugins) suggests genomes for common organisms, such as GRCh38 for Homo sapiens. For an organism outside that mapping, the user must set the genome by hand, and there are two ways to proceed. One passes custom genome and gene files to the nf-core pipeline:

```bash
nextflow run nf-core/rnaseq --fasta /path/to/genome.fa --gtf /path/to/genes.gtf
```

The other checks which iGenomes references are available, using the skill's `manage_genomes.py` script:

```bash
python scripts/manage_genomes.py list
```